**Q: How do I see the whole message another Claude Code session sent, instead of the one-liner?**

Claude Code gives you three ways to read the full text of an incoming cross-session message:

- Press `Ctrl+O` to open the transcript viewer, where the text appears under the sender's session name.
- In fullscreen rendering, click a preview line that leaves part of the message out, and it expands in place.
- Start the session with `--verbose`, which shows the full text instead of the preview.

If Claude is busy and hasn't received the message yet, open the transcript viewer and scroll to the end. The message is listed there under `Waiting to be delivered`, which requires Claude Code v2.1.309 or later.